Messages from several lines of work are tangled together in the trace view of a conference-planning tool. It runs on Claude Managed Agents with multiagent orchestration, so one session has several threads, and the developer wants to follow only the thread that handled catering, in order.

Each thread can be isolated through an attribute on its OpenTelemetry spans, the steps that make up a trace. `gen_ai.conversation.id` holds the session thread ID. The developer groups spans by `gen_ai.conversation.id`, picks the catering thread's value, and sorts those spans by start time, which lets the thread be read as a transcript.

Grouping by `anthropic.session.id` answers a different question, since it returns the whole session with all its threads. Prompts and responses appear on spans only in the Full content mode; the default, Metadata only, leaves them out.